Block and Campfire were named in Anthropic's October 30, 2025 article "Building AI agents for financial services" as organizations whose AI agents amplify teams rather than replace them. The article listed three uses. Design teams turn ideas into working prototypes without coding barriers. Operations teams automate case ticket closure. Accounting teams query financial data through natural language, perform flux analyses (reviews of how balances change between periods) and access audit support.